**Coaching with evidence from client conversations**

A regional director oversees advisors in six offices and cannot sit in on their meetings. She believes some teams serve clients better than others, but when she coaches, she has only impressions to point to.

Zocks offers a capability called conversation intelligence for this kind of oversight. Zocks is an AI assistant for financial advisors, powered by Claude and listed on the Claude Marketplace. According to Zocks, conversation intelligence shows three things across every office and advisor: which topics come up, how clients feel, and where service is thin.

Zocks says this view gives a firm the evidence to coach the rest of the team to its top advisors' standard. Because the view covers every office and advisor, the director could look at where service is thin and bring that finding to a coaching session.